**Auto-update fallback for overlapping ranges with no matching tag**

Auto-update in Claude Code has a fallback for a dependency that several installed plugins constrain with version ranges. If the ranges overlap but no git tag falls within the shared range, auto-update turns to the marketplace's current copy of the dependency. The fallback has a condition: when the `version` of that copy lies outside the range of any installed plugin, auto-update skips the update.